Suppose a developer creates a Claude Platform on AWS workspace in `us-west-2` and expects the model to run in the United States as a result. The workspace's AWS region makes no such guarantee, because it doesn't pin where inference happens. Inference stays within US data centers when the US inference geography is in effect, and that choice carries a 1.1x multiplier on pricing. On Claude 4.6 and later models, a request asks for it by setting `inference_geo="us"`.